**Let the language do the path checking**

To confirm that a file Claude requested lies inside the memory directory, rely on the path security utilities that ship with your programming language. This matters because your application executes each operation of Claude's memory tool, and a path like `/memories/../../secrets.env` can escape the directory. In Python, canonicalizing and then testing containment looks like this:

```python
import pathlib

def check(path):
    base = pathlib.Path("/memories").resolve()
    return pathlib.Path(path).resolve().relative_to(base)
```

The two utilities at work are `pathlib.Path.resolve()` and `relative_to()`.